`drop_block` still has a cost, and it can appear on the output side of a Claude API bill. The option discards replayed `thinking` blocks that no longer match the conversation under the preserved-thinking check, and those discarded blocks aren't billed. A preserved-thinking model such as Claude Haiku 5.5 can no longer read that reasoning, however, so it re-creates it. Producing the reasoning again can increase the number of output tokens.